**Q: Why is Claude Code in VS Code asking permission for browser actions? I connected with `@browser` and assumed that counted as approval.**

Connecting with `@browser` doesn't exempt a session. In Claude Code 2.1.296 (October 9, 2026), Claude in Chrome, which handles those browser actions, was changed in VS Code to ask before acting in every session, `@browser` sessions included. This brought VS Code in line with how the terminal behaves.

You don't have to approve the same site over and over. Allow the site for the session, and the repeat asks for it stop.